`parent_thread_id` distinguishes the primary thread from child threads in a Claude Managed Agents (beta) thread list. The full list includes the primary thread, for which the field is `null` (`None` in Python, `""` in Go). All remaining entries are child threads. A second field, `workflow_run_id`, is `null` on every thread except those that belong to a workflow run.